A note-taking app caches Claude conversations by user ID. One novelist opens two tabs, one per manuscript, and turns from both chats land in the same list. The Claude API's diagnosis looks inconsistent: `foreign_prefix` on some requests, `system_and_tools_changed` on others.

Both can point to one bug. With preserved thinking, a `thinking` block's `signature` records the conversation it came from, and here a block from another conversation is being replayed. On a long conversation the diagnosis is pattern `foreign_prefix`, kind `unrelated`. On a short one it is an ordinary `system_and_tools_changed` with kind `multiple`, which can send a developer hunting through prompt code.

No pair diff exists for this case, because the block belongs to a different conversation. The places to inspect are session keys and multiplexed stores, and the fix is the keying: one key per conversation.